**`claude auth status`**

Claude Code's `claude auth status` command shows the CLI's authentication status. JSON is the default output format, and the `--text` flag switches it to a human-readable form. The exit code carries the result as well: 0 means you are logged in, and 1 means you are not.

```bash
claude auth status
claude auth status --text
```